Windows users of Claude Desktop must switch to the OpenSSH client for every host before they can open an SSH remote session on a server that permits a single session per connection. Mac and Linux users already connect through OpenSSH by default, so their requirement is version 3.1623.0 or later of the app. The built-in SSH client can't connect to such a server. The setting behind the limit is `MaxSessions 1` in the host's `sshd_config`.